# Questions and answers: reading Claude Code's messages about conversation history

**Are "tool use concurrency issues" and "orphaned tool_result" separate problems?**

No. In Claude Code, these five 400 errors share one meaning: `due to tool use concurrency issues`, `orphaned tool_result in conversation history`, `duplicate tool_use ID in conversation history`, ``unexpected `tool_use_id` found in `tool_result` blocks`` and `thinking blocks ... cannot be modified`. Each says that the history's sequence of tool calls (`tool_use`), tool results (`tool_result`) and `thinking` blocks has stopped matching what the Claude API expects.

**Is `[Unsupported tool content removed]` an error?**

It is a placeholder and needs no action. On a direct connection to the Anthropic API, Claude Code v2.1.246 or later takes out tool content that the API doesn't accept when it loads or previews a saved session. The line stands where such content lay between two thinking blocks, and the session proceeds without it.

**Why does a conversation contain system messages at all?**

Claude Code delivers some reminder and attachment text that way. If the API objects to a position with `role 'system' must precede an 'assistant' message or end the array`, Claude Code v2.1.280 or later makes one more attempt with the text as ordinary user messages. Sibling wordings, such as `use the top-level 'system' parameter for the initial system prompt`, receive identical treatment.

**What do the errors about encrypted fields refer to?**

``Invalid `encrypted_content` in `search_result` block``, ``Invalid `encrypted_index` in `text` block`` and `Failed to decrypt web search result content` all mean that the history includes hosted web-search content which the API can't decrypt. ``Invalid `encrypted_stdout` in `encrypted_code_execution_result` block`` names the encrypted output of a hosted code execution program that had read such search results.